REVIEW.md in anthropics/anthropic-sdk-python includes two repository-specific Important findings about names and exports. The first is a `TypeAlias`, plain assignment or empty `BaseModel` subclass that only renames an existing type, unless it keeps an old public name importable. The second is an error exported from one of these toolset files that is not specific to that toolset:

```
src/anthropic/tools/browser.py
src/anthropic/tools/computer.py
```

Shared errors are exported by `src/anthropic/tools/__init__.py`.